**If someone at Anthropic opened our data, can I see when it happened and which team did it?**

Yes. The Compliance API endpoint `GET /v1/compliance/activities` returns an activity of type `anthropic_access` (the `AnthropicAccess` object) when an Anthropic employee accessed customer data under a permitted access reason. Two of its fields answer your question. `accessed_at` is a date-time string giving the moment the data was accessed, and `accessor_department` names the team or department of the employee who accessed it. Both fields are optional and can be null, so your code should handle records that lack either one. To list only these activities, filter the request by type:

```
GET /v1/compliance/activities?activity_types[]=anthropic_access
```